After a tidy-up that sorted the branches of a `catch` block alphabetically, a garden-centre plant advisor began reporting every Claude failure under one generic line. The "invalid key" and "retry later" messages stopped appearing.

Alphabetical order put `Anthropic.APIError` at the top. In the Claude API TypeScript SDK (`@anthropic-ai/sdk`), that is the base class that all the typed error classes extend, so its `instanceof` test also succeeds for the narrower errors and the later branches are never reached. The checks must run from most specific to least specific, with the base class last:

```typescript
try {
  await client.messages.create({
    model: "claude-opus-5-6",
    max_tokens: 16000,
    messages: [{ role: "user", content: "Which herbs tolerate shade?" }],
  });
} catch (error) {
  if (error instanceof Anthropic.BadRequestError) {
    console.error("Bad request:", error.message);
  } else if (error instanceof Anthropic.AuthenticationError) {
    console.error("Invalid API key");
  } else if (error instanceof Anthropic.RateLimitError) {
    console.error("Rate limited - retry later");
  } else if (error instanceof Anthropic.APIError) {
    console.error(error.status, error.message);
  }
}
```